**Requests, system prompts and content blocks in the Anthropic Python SDK**

A call to the Claude API from Python goes through `client.messages.create`. A basic request names a model, gives a `max_tokens` value and supplies `messages`, a list of entries that each have a `role` and `content`.

```python
import anthropic

client = anthropic.Anthropic()

response = client.messages.create(
    model="claude-opus-5-6",
    max_tokens=16000,
    messages=[
        {"role": "user", "content": "What is the capital of France?"}
    ]
)
```

The reply does not arrive as one string. `response.content` holds a list of objects called content blocks, and they come in several kinds, among them `TextBlock`, `ThinkingBlock` and `ToolUseBlock`. Code should look at a block's `.type` first and read `.text` only when the type is `"text"`:

```python
for block in response.content:
    if block.type == "text":
        print(block.text)
```

Standing instructions for the model, known as the system prompt, go in `system`, a top-level parameter beside `model` and `messages`. The simplest form is a string:

```python
response = client.messages.create(
    model="claude-opus-5-6",
    max_tokens=16000,
    system="You are a helpful coding assistant. Always provide examples in Python.",
    messages=[{"role": "user", "content": "How do I read a JSON file?"}]
)
```

The same parameter also takes a list of text blocks. That form lets a block carry a `cache_control` marker for prompt caching, as in `system=[{"type": "text", "text": STABLE_SYSTEM, "cache_control": {"type": "ephemeral"}}]`, where `STABLE_SYSTEM` is a variable holding the prompt text.